The prompt builder for a ferry-timetable assistant is forty tidy lines, and its unit test passes: build a request, check that the fields are right. Still, `cache_read_input_tokens`, the Claude API usage field counting tokens served from the prompt cache, stays at zero across repeated requests.

Reading the code or inspecting a single request tends to miss this class of bug. Serialization may be nondeterministic. A library may reorder keys or fields. A value may hold steady within one request and change in the next. Because the cache key comes from the exact bytes of the rendered prompt, any of these invalidates everything after it.

Comparing real consecutive payloads exposes them. Log the full JSON bodies, remove the `cache_control` markers, diff adjacent pairs, and take the first divergence inside the shared prefix as the invalidation point.